# The QuickDesign UGC video pipeline

The QuickDesign skill in the anthropics/claude-plugins-community repository contains a document, `pipelines/ugc-video.md`, that describes itself as the official method for producing talking-avatar and UGC (user-generated-content style) promo videos with the QuickDesign CLI, `@quickdesign/cli`. The skill applies it to any video with a spoken script, whatever the total length.

A video is assembled from several short clips called segments, each produced by one call to Seedance 2.0 R2V (reference-to-video). To keep the voice the same from clip to clip, the audio extracted from segment 1 is always passed as `--reference-audio` to every later segment. The finished segments are joined with ffmpeg `-c copy`.

The default model slug is `seedance-2.0-r2v`. According to the skill, no other currently active model offers all four primitives that the method depends on:

1. Reference labels such as `@Image1` and `@Image2`, which anchor identity and setting without long verbatim descriptions.
2. An audio reference, `audio_urls`, which locks the voice character across segments without text-to-speech (TTS) chains.
3. An integer duration grid from 4 to 15 seconds.
4. A reasonable price for iteration, about 440–520 credits for an 11–13s segment with audio.

Segment planning follows from the third primitive. The agent counts the words in the script, allowing about 30 words for a Seedance 2.0 segment at a natural pace of 2 words per second. It divides the script at sentence or beat boundaries so that no segment needs padding. The last segment may run shorter than the others, for example 8s for a punchy call to action.